After installing a plugin for claude.ai chat, a user may find that its `http` or `sse` MCP server isn't working yet. The remaining step is on the plugin's page, under **Connectors**: chat lists a remote MCP server with a fixed URL there, and it has to be added or connected before it functions. Cowork uses the same **Connectors** area for connecting the server it loads. In Claude Code, this kind of remote server loads with the plugin.